**We have workers in three languages for self-hosted Claude Managed Agents. Could you show the same setup in each: sync memory every ten seconds, and don't actually delete anything yet, only report it?**

Both settings go on `EnvironmentWorker`, the SDK worker that syncs memory stores with your sandbox. Watch the units: Python takes seconds, TypeScript milliseconds, and Go a duration.

Python:

```python
EnvironmentWorker(client, environment_id=..., environment_key=..., workdir="/workspace", memory_sync_interval=10, memory_sync_deletions="log_only")
```

TypeScript:

```typescript
new EnvironmentWorker({ client, environmentId, environmentKey, workdir: "/workspace", memorySyncIntervalMs: 10_000, memorySyncDeletions: "log_only" })
```

Go, as fields in `environments.EnvironmentWorkerOptions`:

```go
MemorySyncInterval:  10 * time.Second,
MemorySyncDeletions: environments.MemorySyncDeletionsLogOnly,
```

Ten seconds is faster than the 15 s default and above the 5 s minimum. The log-only mode reports each delete it would have made in the store without performing it.